**Canopy build plan: bulk operations**

Bulk operations, in the Canopy build plan, are actions applied to several issues at once. Users select multiple issues with checkboxes or Cmd+click, or select all visible issues. They can then bulk update assignee, priority, labels, sprint or status, or bulk delete with confirmation. A clear selection button and a selection count indicator are specified as well. The plan, `prompts/canopy/BUILD_PLAN.md`, describes the JIRA-like Canopy app and sits in Anthropic's archived `riv2025-long-horizon-coding-agent-demo` repository.